A team building a recipe-and-grocery assistant in Python wants a script that reports, after each test run, how many lookups Claude bundled per reply.

With the Anthropic Python SDK, they keep the Message objects that `client.messages.create` returns and count `tool_use` blocks, each of which is one tool call:

```python
messages = []  # Message objects returned by client.messages.create across your run

tool_call_messages = [
    msg for msg in messages if any(block.type == "tool_use" for block in msg.content)
]
total_tool_calls = sum(
    len([block for block in msg.content if block.type == "tool_use"])
    for msg in tool_call_messages
)
avg_tools_per_message = (
    total_tool_calls / len(tool_call_messages) if tool_call_messages else 0.0
)
print(f"Average tools per message: {avg_tools_per_message}")
```

The filter keeps only messages that called a tool, and the `0.0` fallback covers a run in which none did. A printed value above 1.0 indicates that parallel tool calls are working.